**More Claude Academy enrollments than one response holds**

A single Admin API response holds at most 1,000 Claude Academy enrollments, and 20 by default, so a longer list arrives over several requests to `GET /v1/organizations/academy/enrollments`. Each response supplies a value that leads to the following batch. Send it back while leaving the filters and the order unchanged, and stop once it comes back as `null`, because that response was the final one. The response field is `next_page`, and the request parameter that receives it is `page`.